A developer at a tutoring startup receives a mix of student questions, some trivial and some requiring several steps of logic. He has started writing a classifier to guess how much reasoning each question deserves before it goes to Claude.

With Claude Sonnet 5.5 (model ID `claude-sonnet-5-5`), the model makes that decision itself. Its extended thinking, the feature in which Claude reasons before giving a final answer, is adaptive: the model decides how much to think for each request. In the Anthropic Python SDK he requests it like this:

```python
response = client.messages.create(
    model="claude-sonnet-5-5",
    max_tokens=16000,
    thinking={"type": "adaptive"},
    messages=[{"role": "user", "content": question}],
)
```

Adaptive thinking is also the default on Claude Sonnet 5.5, so leaving out the `thinking` parameter gives the same mode. He can still steer how hard the model thinks overall with `output_config={"effort": ...}`.